**I do most of my brainstorming in Claude.ai. I assume Lovable is totally separate and has no link to it?**

That assumption is mistaken. Lovable, the platform for building full-stack apps and websites through conversation, is now natively connected to Claude.ai. Its Claude Marketplace listing says this connection lets you go from an idea to a deployed app, "ideating, building, and shipping in one motion." In other words, the listing presents coming up with the idea, building the app and shipping it as one continuous flow, and it credits the native link between Lovable and Claude.ai for making that possible.